A TypeScript application that wants to show Claude's output as it is produced, while tool calls are executed automatically, combines streaming with the beta tool runner. Create a client with `new Anthropic()` from `@anthropic-ai/sdk`, then pass `stream: true` next to `tools` in a call to `client.beta.messages.toolRunner`.

```typescript
import Anthropic from "@anthropic-ai/sdk";

const client = new Anthropic();

const runner = client.beta.messages.toolRunner({
  stream: true,
  tools: [getWeather], // built earlier with betaZodTool
  model: "claude-opus-5-6",
  max_tokens: 64000,
  messages: [{ role: "user", content: "Is it sunny in London?" }],
});
```